The baseline step of Anthropic's single-agent-loop-kit skill begins its run with a request for permission. Claude is told to ask the person before spending anything, and that includes the probe, the small trial run that comes ahead of the full baseline. The request states which eval will be used and which two tasks will be probed, and it asks for a yes to those few conversations.